The output of a custom tool reaches a Claude Managed Agents session as a new event that the client sends. A result is sent only for a permitted call: read `evaluated_permission` on the tool call event, confirm it first if it says `ask`, and send nothing if it says `deny`. For a permitted call, a Java client builds an event with the call's ID and the output text. The Anthropic Java SDK's beta class for it is `BetaManagedAgentsUserCustomToolResultEventParams`, added to an `EventSendParams`; both import from `com.anthropic.models.beta.sessions.events`.

```java
var result = BetaManagedAgentsUserCustomToolResultEventParams.builder()
    .customToolUseId("sevt_abc123") // id of the agent.custom_tool_use event
    .addTextContent("All 42 tests passed.")
    .build();

client.beta().sessions().events().send(session.id(), EventSendParams.builder()
    .addEvent(result)
    .build());
```